**Verify** is the control beside each key in the Claude Console's **Encryption keys** list on Claude Platform. Clicking it checks a customer-managed encryption key (CMEK), such as a Google Cloud KMS key you just added. A passing check displays **Connected**, and a failing one displays **Connection failed**. In the setup sequence, this step falls between adding the key and attaching it to a workspace.